REVIEW.md in anthropics/anthropic-sdk-java closes its repository-specific rules with three things reviewers should not report. The first is a test that uses `@Isolated` where the Tests part of `CLAUDE.md` asks for a `@ResourceLock`. The second is a warning on `System.err` that does not check the log level. The third is a helper that uses the default `jsonMapper()` and not the client's `jsonMapper` option.